**When I benchmark a new Claude model on agentic search, I assumed I should upgrade the grader to match it. Isn't that what the Cookbook harness does?**

No, it keeps the grader fixed. The June 25, 2026 Claude Cookbook agentic search harness, written in Python for the Messages API, uses two separate models: `claude-sonnet-5-5` is the model under test, and `claude-opus-4-6` grades the answers.

```python
MODEL = "claude-sonnet-5-5"
GRADER_MODEL = "claude-opus-4-6"
```

The grader is the model that judges each final answer. Holding it constant is what keeps scores comparable across the models you test. To evaluate a different model, change `MODEL` and leave `GRADER_MODEL` alone; otherwise the two scores you compare would have been produced by different judges.